Review by a professional biostatistician and a Pre-Submission meeting with the FDA both remain to be done after a protocol has been generated, because the generated document stands in for neither. A team holding such a draft for a device or drug study has a preliminary protocol only. This point is made in the disclaimer of the clinical-trial-protocol-skill, found in the anthropics/life-sciences repository, which lists both among the things its output does not substitute for.